Caching repeated context and counting tokens ahead of a request are different jobs, yet a TypeScript developer using the Claude API finds them in the same place. Prompt caching is a `cache_control` setting on the `create` method, and token counting is its own method, `countTokens`. Both hang off the regular `client.messages` namespace, the one used for a basic message request, and neither call goes through `client.beta.messages`. The full paths are `client.messages.create` for the cached request and `client.messages.countTokens` for the count.